**Specific instructions in prompt design for Claude**

Prompt design for Claude, Anthropic's AI model, means writing the instructions Claude will follow, and its core rule is specificity: give Claude very specific instructions about exactly what you would like it to do. "Help with this report" leaves the task open. "Summarize this report in five bullet points for a sales team, focusing on quarterly revenue" states it. The rule follows from the fact that Claude has no context about you, your task, or your organization.